**Q: How are projects, issues and comments keyed if Canopy keeps everything in one DynamoDB table?**

The Canopy build plan (prompts/canopy/BUILD_PLAN.md in Anthropic's archived riv2025-long-horizon-coding-agent-demo) uses a single-table design with composite keys, made of a partition key (PK) and a sort key (SK). The plan lists these patterns:

```
PK: PROJ#{projectId} | ISSUE#{issueId} | SPRINT#{sprintId} | USER#{userId}
SK: METADATA | ISSUE#{issueId} | COMMENT#{commentId} | ACTIVITY#{timestamp}
```

A partition key therefore names a project, issue, sprint or user through its prefix and ID. The sort key is either the literal METADATA or a prefixed value for an issue, a comment, or an activity identified by its timestamp.